The daemon that owns the build has an exclusive role in the survey build step of Anthropic's Claude Code Migration Kit. According to `prompts/05-survey-build.md`, it is the only process that reruns the survey build, the scripted build over everything whose error list forms the work queue. It does so once per round to produce the next queue. The prompt's instruction for the rounds is "Repeat to zero."